**How does Claude Haiku 5.5 compare with Sonnet, Opus, and Fable on speed and cost?**

*We're picking a model for a snappy feature on a tight budget and I'd love a side-by-side before I pitch it to the team.*

Among these four models, Claude Haiku 5.5 is the quickest and the cheapest. Prices below are base input / output rates per million tokens.

| Model | Comparative latency | Price |
| :-- | :-- | :-- |
| Claude Haiku 5.5 | Fastest | From $0.10 / $0.50 |
| Claude Sonnet 5.6 | Fast | $2 / $10 |
| Claude Opus 5.6 | Moderate | $4 / $20 |
| Claude Fable 5.2 | Moderate | $8 / $40 |

The Haiku starting price covers prompts up to 100,000 tokens. Latency labels are relative to the current lineup. What you actually measure varies with prompt length, output length, and thinking effort.